Entries in `allowed_domains` or `blocked_domains` that include a path behave differently for the Claude API's two web server tools. Web search supports subpaths and matches anything that follows the path, so `example.com/blog` matches `example.com/blog/post-1`. Web fetch compares only the domain, and an entry containing a path never matches any URL that web fetch requests.